**No icon above an empty editor**

Tom writes technical manuals in VS Code and has just installed Claude Code there. He closed all his files to start fresh, and now he sees nothing at the top right of the editor to click. He suspects the installation failed.

The Claude Code VS Code extension shows its Claude icon in two places: at the top right of the editor, and in the Activity Bar on the left. The icon in the editor appears while a file is open. With no file open, Tom shouldn't expect to see it there.

The fix is to open a file and look at the top right again. If the icon is still missing, the other checks are workspace trust, a VS Code version of 1.94.0 or later, and conflicts with other AI extensions.